**Troubleshooting: a Claude Compliance API integration does not show the data you expected**

The Claude Compliance API lets third-party security platforms monitor Claude activity. When expected data is absent, check which product you use and what the chosen integration is designed to do.

**Symptom: no prompts or model responses appear for a Claude Platform account.**
Conversation content is not available through the Compliance API for Claude Platform. That product provides activity feed events, covering admin and system events and resource events. Chats, uploaded files, and projects are available on Claude Enterprise.

**Symptom: Salt Security shows MCP servers but no chat text.**
This is intended. Salt Security keeps a continuous, authoritative inventory of each MCP (Model Context Protocol) server connected to Claude Enterprise, whether added, removed, or active. Its single read-only scope never touches prompts or conversation content. To locate sensitive data inside projects, chats, prompts, and files, look at Sentra, which also identifies data exposure risks and extends data security and compliance controls to AI environments.

**Symptom: ReliaQuest is connected, but reviewers want conversations in a reviewable format.**
ReliaQuest GreyMatter brings in Claude Enterprise activity data so that security and IT teams can see activity logs and detect threats or unwanted behavior. Collection for review is the purpose of RelativityOne, which serves legal, compliance, and security teams. It collects Claude Enterprise prompts and responses, including chats, uploaded files, and projects, then automatically maps, preserves, and processes them. Processing includes normalization into Relativity Short Message Format (RSMF), with the metadata and transparency needed for defensibility kept intact.

**Symptom: an Owner cannot find the Compliance API toggle.**
In Claude Enterprise, only the Primary Owner can enable it, from Organization settings > API.